**Who runs Lazy AI, and what was the idea behind starting it?**

Peter Szalontay is Co-Founder & CEO of Lazy AI, a platform that uses Claude to let people build web apps through conversational prompts. In Anthropic's case study on the company, he described the founding aim this way: "We wanted to create a global community where building software is fun and accessible." He named several reasons people might come to the platform, saying, "Whether users want to experiment, create for fun, learn, or—as we ourselves do—use these skills for business, Lazy AI is the perfect playground."